**Suppose a lot of watchlist companies file in the same week. My reading is that the Research Desk memo agent checks every one but updates only a few. Is that correct?**

That is correct. The weekly memo prompt `memo_task.md`, part of the Research Desk workshop sample for Claude Managed Agents in Anthropic's anthropics/cwc-workshops repository, tells the agent to check each watchlist company for a new 10-K or 10-Q filed since the desk's note on that company.

Companies with a new filing get what the prompt calls a "focused update": the agent refreshes the numbers and risk changes, then updates the company's note in the desk memory. The cap applies to this update work. In the prompt's words, "limit yourself to the three most significant if there are many."